**Q: I have an exhaustive switch over a subagent's `service_tier` for "standard", "priority" and "batch". After upgrading the TypeScript Agent SDK it stopped being exhaustive. What changed?**

The published `AgentOutput` type, which describes the `Agent` tool's result, was narrower before v2.1.207. It typed `service_tier` as `"standard" | "priority" | "batch"`; the field is now `string | null`, so your switch needs a default branch and a null case.

The older type also omitted `worktreePath`, `worktreeBranch`, `citations`, `toolStats.frameCount`, and the `inference_geo`, `speed` and `iterations` usage fields. If your code reads stored results, keep in mind that fields `AgentOutput` marks optional can be absent on results recorded by earlier versions.